The Compliance API's messages endpoint depends on the organization's key when it serves local session transcripts in a Claude Enterprise organization with customer-managed encryption keys (CMEK). These transcripts, from sessions on users' machines, are encrypted with that key. If the key can't be used, the endpoint responds with 503 Service Unavailable in place of transcript content. Session metadata continues to be listed.